**Q: I set `ANTHROPIC_API_KEY` in my shell, so the Claude Code VS Code extension should just pick it up. Why is it still asking me to sign in?**

Setting the variable in a shell doesn't always prevent the sign-in request. You have two ways forward. One is to sign in with your Claude account.

To use the key instead:

1. Install the standalone Claude Code CLI.
2. Run `claude` in the shell where you set `ANTHROPIC_API_KEY`, and approve the key.
3. Quit VS Code, then start it from that same shell so that it inherits the variable:

```bash
code .
```

Launching from that shell is what passes `ANTHROPIC_API_KEY` to VS Code, so quit the running editor first.